**Getting past `SAMEORIGIN` by adding a directive**

At a property-management firm, a shared proxy adds `X-Frame-Options: SAMEORIGIN` to every response, and Lena can't easily change that. She wants the firm's maintenance-scheduling website to appear inside her MCP App in Claude, but the frame stays empty and the developer console error names `X-Frame-Options`. Her first idea is to run a second copy of the website outside the proxy.

A response-header change on the site solves it. Lena has the site send a `frame-ancestors` directive that lists two entries: the sandbox host and `https://claude.ai`. The sandbox host is the host under `claudemcpcontent.com` from which her connector's views load, and it differs per conversation unless she sets `ui.domain`. The fix works because a browser that receives both headers obeys `frame-ancestors`, so the `SAMEORIGIN` value no longer decides whether the site loads.